A majority positive vote over 72 hours is what approves a new problem-focused discussion group in the Model Context Protocol (MCP) community. The vote takes place in the private #community-moderators Discord channel, called by a community moderator who has reviewed a template submitted in #wg-ig-group-creation. Approval is not permanent: it may be reversed whenever, say, further input arrives, and core and lead maintainers hold a veto. This is the Interest Group creation process in SEP-1302, created 2025-08-05.